A new associate in a legal operations team is told that the department has an assistant for tracking regulators. He isn't sure what to type to get it going, or whether a notice forwarded by a colleague counts.

The `reg-feed-watcher` skill, in the regulatory-legal plugin of anthropics/claude-for-legal, is meant for three kinds of trigger. The first is a user saying "check the feeds", "what's new" or "regulatory update". The second is a run from the scheduled agent. The third is someone manually pasting a regulatory development for classification and diff, which covers the forwarded notice.

For a feed check, the skill pulls each feed, filters by materiality and outputs what remains. It gives its reason plainly: "The filter is the value — unfiltered feeds are noise."